**What does turning off Allow "Skip all approvals" mode actually stop?**

It stops users from letting Claude act without asking for approval, and that includes using tools, editing files, and browsing websites. The setting is in Organization settings. In the new unified Claude experience, which Enterprise admins see as Chat and Cowork unified, it specifically applies to two things: scheduled tasks and the built-in browser. A separate setting, Allow "Automatically approve" mode, controls whether users can let Claude approve actions on its own, so check which of the two you mean to change.